The alts-brief skill in Anthropic's Claude for Financial Advisors plugin prepares a brief on a client's alternative investments from reads of connected platforms. When a read returns the status `NOTHING FOUND`, the skill tells Claude not to build the position table and never to put an illustrative table in its place. Claude is to write "no alts positions found for [client] in [platform]" and name what the read searched. With that detail the advisor can judge whether the positions are truly absent or the search was faulty.